One total token number per day is all that a travel-planning assistant's home-made log records. The team can't tell how much of it was fresh prompt text, how much was reused text, and how much was Claude's replies. The log also ignores the web lookups that the assistant performs.

The usage endpoint of the legacy Usage and Cost API, `/v1/organizations/usage_report/messages`, keeps these apart. It measures four kinds of tokens: uncached input, cached input, cache creation and output. The two cache figures relate to prompt caching. Beyond tokens, it tracks usage of server-side tools such as web search, so the lookups appear too.

To call it, the team needs a Claude Console organization and an Admin API credential, such as an Admin API key sent in `x-api-key`. New integrations should use the Usage and Cost Analytics API (beta).